Aboard a cargo ship, engineers troubleshoot pumps with a maintenance assistant that reaches the Claude API over a metered satellite link. The developer ashore has two bills to shrink, the API invoice and the data plan, and hopes that having Claude reuse earlier parts of the conversation will shrink both.

Prompt caching helps with the invoice only. It changes the price of resent tokens, not whether they travel. On each turn the assistant still sends the full conversation: system prompt, tool definitions and every earlier turn. The portion that is already cached is then billed at the model's cache-read rate, a small fraction of the base input price that varies by model.

The developer should turn caching on, leave it on, and count the benefit in the API forecast. The satellite budget should keep assuming that requests grow as a troubleshooting session gets longer.